Every test that passes a seed catalog by web link fails for a new developer on a gardening app, while tests using uploaded files pass. The links open normally in a browser. The Claude API response carries the error code `organization_media_urls_disabled`.

The links and the code aren't at fault. That code appears when an admin of the organization has disabled PDFs by URL, a setting in the Claude Console. While it's off, any request whose `document` block references a PDF by URL is refused.

Two other source kinds remain usable. The app can fetch the catalog itself and include it as base64 data, with `"type": "base64"` and `"media_type": "application/pdf"` in the `source`. Or it can upload the catalog to the Files API and refer to it by `file_id`, the better match for a catalog that is queried repeatedly.